**Q: Odd one: my hand-written JSON for a Managed Agents toolset still goes through untouched, but the typed SDK shows different types for `configs`. Which is right?**

Both are consistent with the August 19, 2026 change to Claude Managed Agents. In the `agent_toolset_20260401` toolset, `configs` is the array of per-tool settings. After that release, each entry was identified by its `name`, and a `type` field could type the entry but was optional. A request whose entries held only `name`, `enabled`, and `permission_policy` therefore continued to work, which explains why your JSON was accepted. The visible difference was in the typed SDKs, where `configs` entries became per-tool types. Code that builds those entries through SDK types is the place to review.